**Why does my first Managed Agents grading event say `iteration: 0`?**

I expected a 1 there. Did the grader skip a round, or is this a bug?

```json
{
  "type": "span.outcome_evaluation_start",
  "id": "sevt_01def...",
  "outcome_id": "outc_01a...",
  "iteration": 0,
  "processed_at": "2026-03-25T14:01:45Z"
}
```

**Answer:** Nothing was skipped. Claude Managed Agents (beta) emits `span.outcome_evaluation_start` when the grader, which checks the agent's work against your rubric, begins evaluating one iteration loop. The event includes `id`, `outcome_id`, `iteration` and `processed_at`. The `iteration` field counts revisions from zero. A value of `0` marks the first evaluation, `1` marks the re-evaluation that follows the first revision, and the count continues from there.